`data/connect-token` is the file that stores the connect token on a Docker Compose install of a Claude Enterprise MCP tunnel. To replace a leaked token, run this from the deployment directory:

```bash
(
  sudo -v && printf 'Connect token: ' && read -rs TOKEN; echo
  [ -n "$TOKEN" ] && printf %s "$TOKEN" |
    sudo install -m 0400 -o 65532 -g 65532 /dev/stdin data/connect-token &&
    sudo ls -l data/connect-token
)
```

The file gets mode `0400`, owner `65532` and group `65532`. The listing should show the current time and a size above zero.